A tag read failure affects the entire response on the Claude Compliance API local session endpoints, which return Claude Enterprise sessions from users' machines. Tags are user-set labels such as cost codes. If the API can't read them for even one session, the whole request ends in a 503 error. Send the request again, using backoff between attempts.